**Q: After attaching a few Agent Skills to a Claude API call, do I need routing code that decides which one fires? And can more than one work on the same job?**

You don't need a router. Agent Skills are folders of instructions, scripts and resources that you list in the `container` parameter of a Messages request, alongside the code execution tool. On a model that supports Skills, such as `claude-opus-5-6`, the listed Skills are loaded and used automatically when they are relevant to what the request asks for.

Several Skills can also compose in one workflow. Attach Anthropic's `xlsx` and `pptx` Skills and ask "Analyze sales data and create a presentation", and the Excel analysis and PowerPoint creation combine in a single request.